Claude Academy's course "Building Effective Human-Agent Teams" teaches four principles for healthy teams in which people and AI agents work together. They are clear roles, a written north star (the goal that the team works toward), gradual release, and the right information access. One lesson in the course sets applying all four principles as a learning objective, alongside explaining how work changes when a team moves from single-player AI to multiplayer AI.